Async tools limit how threshold compaction (beta `compact-2026-01-12`, summarization at a token trigger) can be applied to a Claude message thread. Compacting a thread means starting a new one from the summary, and an async tool call can still be running at that moment. The new thread cannot accept the results that such a call returns later.